**What the automated review can see on your screen**

The most recent screenshot from a task in which Claude operates a browser or your computer can be visible to the automated check that evaluates Claude's actions. A copy of that image can be retained by Anthropic as part of its record of the check. This applies to Claude Cowork in the mode named "Automatically approve," or Auto, where Claude continues without stopping to ask about every step.